Where should requests go when you want Claude Mythos 5.2, Mythos 5.1, or Mythos 5 to write loops and conditionals that call your tools, instead of making one model round trip per call? Send them to the Messages API on Microsoft Foundry (hosted on Anthropic), Claude Models on Google Cloud (Anthropic managed), or the Claude API. This behavior is programmatic tool calling, and it needs the code execution tool at version `code_execution_20260120` or later. Avoid Claude Platform on AWS for this pairing, because its list for the feature omits those models.